Protected health information (PHI) in Claude traffic rules out one option on Google Cloud's Agent Platform. Having signed a Business Associate Agreement (BAA) with the cloud provider does not change the outcome, since the prohibition holds with or without that agreement. The offering that is off limits for PHI traffic is Enterprise Frontier Safeguards (EFS), which is in beta.